**Why a short remark before a tool call arrives as `text`**

An application calling Claude Sonnet 5.5, Claude Sonnet 5.6 or Claude Opus 5.6 through the Claude API may see a brief remark in a `text` block before one tool call and a `thinking` block before another. These models split their notes by length. Remarks that are short remain ordinary `text`, and notes that exceed a sentence or two go into `thinking` blocks, where they are known as progress updates (beta).